**Directory-printing substitutions in Claude Code's critical-path check**

The critical-path check in Claude Code, which protects directories such as your working directory from `rm` and `rmdir`, flags a target variable that the same command assigns from a directory-printing substitution. `$(pwd)` and `$(git rev-parse --show-toplevel)` are examples of such substitutions:

```bash
D=$(pwd); rm -rf "$D"
```

Claude Code treats this as a critical-path removal because the assigned value can name your working directory or your repository root.